Among the Claude Sonnet models, the one whose training data ends in January 2026 is Claude Sonnet 5. A question about something that happened in February 2026 lies beyond that end date, which Anthropic calls the knowledge cutoff. Sonnet 5 might not know of such an event, and what it says about the event may be inaccurate.